**Comparison: converted leads in Zoho CRM and Salesforce under the Small Business plugin**

A converted lead is one that the CRM has moved out of lead status. Anthropic's Small Business plugin (knowledge-work-plugins repository) explains in its shared CRM-of-record reference how skills keep such leads off a working list in each system.

| Question | Zoho CRM | Salesforce |
|---|---|---|
| Where leads live | The `Leads` module | The `Lead` object |
| What conversion does | Creates a Contact, an Account and a Deal, and the original leaves the open pool | The converted lead's row persists |
| Filter to apply | `converted=false`, the default | `IsConverted = false` |

For Salesforce, the surviving row is the reason for the filter, since it must be excluded from the lead pool. For Zoho, the reference gives a concrete warning: without `converted=false` on a working lead list, a closed-won customer reappears as something to call. As an illustration, suppose a lead was converted and the resulting Deal later closed as won. A call list that included converted leads would present that existing customer to the owner as a prospect.

HubSpot models the pool differently. Its leads are contacts filtered on `lifecyclestage` equal to `Lead` or `MQL`, while Monday.com has no lead object at all.

A correctly filtered Zoho list is still limited to what Zoho stores. The reference describes Zoho CRM as holding contacts, leads, deals and activity, and says it is "**not** a substitute for a mail connector, a calendar, or a revenue source."